**Q: We're told to stand up a new MCP tunnel beside our research preview one for Claude Enterprise. What was the old Helm chart called, so I don't mix them up?**

The research preview's Helm chart, chart 2, is named `mcp-tunnel`. An install also uses `mcp-tunnel` as its name by default, so the new install beside it takes the name `mcp-tunnel-3` in each step and command, with its files in their own directory.

A tunnel whose page in **Organization settings > Tunnels** shows the banner "This is a beta tunnel" can't be upgraded in place and has to be replaced. Never change the old install's chart: with Argo CD or `helm template`, nothing stops chart 3 from replacing it. Any removal command that names `mcp-tunnel-3` acts on the new install.